The basic system prompt line for parallel tool use encourages Claude 4 and later models to issue several tool calls in one response. Add it to the system prompt of a Claude API request:

```text
For maximum efficiency, whenever you need to perform multiple independent operations, invoke all relevant tools simultaneously rather than sequentially.
```

The instruction targets independent operations and asks Claude to call the relevant tools together instead of one after another.